**Delivery rules for `notifications/elicitation/complete` (MCP SEP-1036)**

The `notifications/elicitation/complete` notification, which reports that a URL mode elicitation has finished, is bound by three rules in Model Context Protocol proposal SEP-1036 (created 2025-07-22, a Final proposal preserved as a historical record):

- It MUST go only to the client that initiated the elicitation request.
- It MUST include the `elicitationId` established in the original `elicitation/create` request.
- Clients MUST ignore it when the ID is unknown or already completed.

```json
{
  "jsonrpc": "2.0",
  "method": "notifications/elicitation/complete",
  "params": {
    "elicitationId": "550e8400-e29b-41d4-a716-446655440000"
  }
}
```